# Support reply: "Can I pace Claude Mythos 5.2 with a task budget on AWS?"

Thanks for writing in about your agent on Claude Platform on AWS. You asked whether Claude Mythos 5.2 can be given a task budget there. A task budget is the beta feature that tells the model how many tokens it has for a full agentic loop, counting thinking, tool calls, tool results and output.

That pairing is not listed. Claude Platform on AWS does offer task budgets, in beta through the Messages API, but no Mythos model is among its supported models. You have two ways forward.

**Keep the model and change the platform.** Claude Mythos 5.2, Claude Mythos 5.1 and Claude Mythos 5 are listed on the Claude API, on Claude Models on Google Cloud (Anthropic managed or Google managed), and on Microsoft Foundry (hosted on Anthropic). Watch the hosting if you pick Foundry, because Microsoft Foundry (hosted on Azure) has no Mythos entry either.

**Keep the platform and change the model.** AWS covers the Fable family: Claude Fable 5.2, Claude Fable 5.1 and Claude Fable 5. If you move later, those three are also listed on the Claude API, both Google Cloud offerings and Foundry hosted on Anthropic, though not on Foundry hosted on Azure.

You also mentioned a prototype on Claude Mythos Preview. For task budgets, that model is listed on the Claude API alone, so neither AWS, Google Cloud nor Foundry covers it.

Changing platforms will not change the feature's status. The Claude API, AWS, both Google Cloud offerings and both Foundry hostings all provide task budgets through the Messages API, and each one marks them Beta.